Porting a tool-using Claude agent from Python or Go means checking whether the target SDK can still automate the loop of running tools and returning their results. Seven SDKs offer that automation as the beta tool runner: Python, TypeScript, C#, Go, Java, PHP and Ruby. The Rust SDK doesn't include it, so a Rust port writes the tool call and tool result handling by hand with the manual loop.